**I'm drafting a system prompt that tells my Claude Opus 5.5 orchestrator when to delegate to Claude Haiku 5.5. Did such a prompt make much difference in Anthropic's coding test?**

The two results were close. Measured against Claude Opus 5.5 alone at `medium` effort on 134 coding tasks in Claude Managed Agents, Claude Haiku 5.5 subagents with no added prompt cost 30% less and passed 3.3 percentage points fewer attempts. With a 113-word delegation prompt as the orchestrator's system prompt, they cost 32% less and passed 4.2 points fewer. The 95% intervals overlap: 27% to 33% versus 29% to 35% on cost. Those savings leave out the extra check that the evaluation ran on tool calls. Counting that check, the saving with the prompt falls to 27%.